# Release checklist for a "Link your Claude organization" button

A team that adds Linked billing through Claude Platform OAuth can run these checks before the button ships. The reference markup follows, with the logo's path data cut down to `...`.

```html
<a class="claude-button" href="/claude/billing/link">
  <svg xmlns="http://www.w3.org/2000/svg" viewBox="0 0 24 24" width="20" height="20" aria-hidden="true">
    <path fill="#D97757" d="..."/>
  </svg>
  Link your Claude organization
</a>
```

- [ ] **The team has accepted the beta status.** Claude Platform OAuth is a Beta Service, which means prerelease software. Anthropic provides it under the team's agreement with Anthropic, such as the Commercial Terms of Service, and under the Service Specific Terms. It might not be suitable for production use, and its endpoints, parameters, and behavior can change while the beta lasts.
- [ ] **The label is exact.** The Linked billing button reads "Link your Claude organization". The Claude sign-in button lets a developer choose among six phrases, but this button has just the one.
- [ ] **The link reaches the team's own server.** The `href` leads to the back-end route that starts the approval. In the markup above, that route is `/claude/billing/link`.
- [ ] **The markup is complete.** The anchor has the `claude-button` class and contains the inline logo ahead of the words, as the sign-in button does.
- [ ] **The styles are present.** The page includes the Claude button CSS, which this HTML needs.
- [ ] **Someone has read the right terms.** Use of the Claude name and logo on this button follows the Linked Billing Beta Terms (anthropic.com/legal/linked-billing-terms). The Linked Identity Terms (anthropic.com/legal/linked-identity-terms) are the ones for the sign-in button.